**Once I tell Claude Opus 5.6 to "Assume the stop was right" after a refusal, the conversation is back to normal, yes?**

Not fully. That sentence comes from Anthropic's sample note, a `user` message telling Claude Opus 5.6 that a safety classifier stopped its response (`stop_reason: "refusal"`). The note has one benefit, one cost, and one limit.

The benefit in Anthropic's testing was that the model argued with refusals less often. The cost was that it became more likely to leave other parts of the stopped request unfinished, so check whether the remaining work got done.

The limit is that the note doesn't prevent repeat refusals. As long as the conversation keeps the refused request, it can be refused again until you reset its context.